Skill 8 (Integration and Synthesis) of the scientific-problem-selection skill, part of the Bio-Research plugin, prescribes three formats for communicating a research project. Format 1 is a presentation of 3 slides delivered in 5 minutes. Format 2 is a 1-page written summary. Format 3 is a 1-minute elevator pitch. They are prepared in Phase 3 of the skill's workflow, which is titled "Communication Formats."